**The Capital Group plugin for Claude: an overview**

Capital Group has a listing in the Claude Marketplace, at claude.com/marketplace/plugins/capital-group. The listing's tagline is "Investment and portfolio insights, right in your workflow," and the plugin gives access to Capital Group's latest investment thinking from inside Claude. It has one stated condition of use: it requires a Capital Group Capital Ideas Pro account.

The plugin's subject matter falls into two groups. The first consists of Capital Group's insights into four areas, which are equities, fixed income, markets and economies. The second consists of the firm's perspectives on portfolio construction, current events and emerging opportunities. In both groups the views are Capital Group's own.

The plugin also offers Capital Group's articles and charts, which the listing describes as "client-ready." Three uses are named for them: informing research, informing due diligence and informing conversations with clients.

Three tools are listed for the plugin, and every name begins with the same prefix, `research___knowledge_`, written with three underscores after the word "research":

- `research___knowledge_get_document`
- `research___knowledge_get_image`
- `research___knowledge_search`

Two of the names continue with `get_`, one ending in `document` and the other in `image`. The third name ends in `search`.